Include order matters for two Zoom Meeting SDK headers in the Windows Custom UI example of the partner-built Zoom plugin, found in the anthropics/knowledge-work-plugins repository. An app that pulls in the participants controller header has to place the audio header above it, and a code comment reading "Before participants!" flags this. The later line is `#include <meeting_service_components/meeting_participants_ctrl_interface.h>`, and the line that has to precede it is:

```cpp
#include <meeting_service_components/meeting_audio_interface.h>
```